Super Teacher is an AI tutoring platform for elementary schools, founded by Tim Novikoff. Anthropic's customer case study lists it as a small education company located in North America. The platform enables teachers to provide personalized instruction in classrooms, and it offers unlimited private tutoring at home for young students across the US. Super Teacher uses Claude, accessed through the Claude Platform, for two kinds of work: developing its platform and creating educational content.